**Q: First time building a Python entrypoint for a Managed Agents sandbox. Which key do I bake into the image so the client can connect?**

None. In a self-hosted Claude Managed Agents (beta) sandbox, the SDK client needs no credential of its own. The worker authenticates with the work item's secret, a per-session credential that your launcher supplies as `ANTHROPIC_WORK_SECRET`.

```python
from anthropic import AsyncAnthropic
from anthropic.lib.environments import EnvironmentWorker


async def main() -> None:
    async with AsyncAnthropic() as client:
        worker = EnvironmentWorker(client, workdir="/workspace")
        await worker.handle_item()
```

Called with no arguments, `handle_item()` reads the forwarded `ANTHROPIC_*` variables. Running on the secret alone requires Python SDK 1.5.0 or later. Keep the environment key and your API key out of the sandbox.